The weekly-prep-brief skill of the partner-built Common Room plugin handles an edge case that its briefing guide labels "No Common Room data". When Common Room holds nothing on an account, the guide gives Claude three steps. It is to note the absence of data explicitly, run external web research, and recommend that the rep check with their team for offline context. The plugin connects Claude to Common Room's MCP server, and its skills ground their output in Common Room signal data.